Alongside its customer-facing chat, a houseplant shop runs a background loop in the same Python process that asks Claude to tidy thousands of product tags. Those housekeeping requests bury the chat entries that the developer actually watches, and filtering them out by hand in the viewer has become a chore.

The Anthropic Python SDK can silence one client and leave others alone. Passing `open_telemetry=False` to the constructor turns off OpenTelemetry spans, the per-operation records shown in the viewer, for that client only:

```python
from anthropic import Anthropic

client = Anthropic()
quiet_client = Anthropic(open_telemetry=False)

quiet_client.messages.create(
    model="claude-opus-5-6",
    max_tokens=1024,
    messages=[{"role": "user", "content": "Tidy these tags: fern, Fern, ferns"}],
)
```

The tag loop switches to `quiet_client`. The chat keeps using `client`, whose calls are traced through the tracer provider registered with `trace.set_tracer_provider(provider)`.